Claude Code v2.1.273 and v2.1.274 each changed what happens to a `/` name that matches no command. Before v2.1.273, cloud sessions and cloud scheduled tasks answered `Unknown command`. Before v2.1.274, those two were the only session types that sent an unmatched name to Claude as a normal message. From v2.1.274, all sessions other than an interactive terminal do so, including `-p` runs, Agent SDK applications, the Desktop app's Code tab, and the VS Code extension's chat panel.